"Stop running work" is the upgrade procedure that begins a change of the dispatcher's proxy or address in self-hosted Claude Managed Agents on Kubernetes. The dispatcher manages sandboxes, and following the procedure through step 3 stops it along with its sandboxes. Your servers stay running. Next, set up the new proxy or address and read a session through it. Continue only when that request returns `200`. This sequence belongs to the network work for upgrades from release 0.16.0 or earlier.